**About to rewrite our prompts. Where does building an eval for a Claude app begin?**

It begins with a question about scope: which use-case or feature do you need a number for first? Answer that before gathering test cases or writing a grader. An eval here means a set of input examples, a way to run the app against each input, and a way to grade each output, and all three depend on the feature being measured.

The rule is one flow per eval. If your Claude-powered app does several things, pin down one of them and leave the idea of a grand unified benchmark aside, because separate features need different inputs and different grading.